Oskar maintains a wrapper script that retrieves Anthropic's messages to his company's organizations from several clouds. He has sketched a config file with a separate version date for each provider, assuming that they must differ.

For List Review Notices, the beta `GET /v1/compliance/review/notices` endpoint that lists Anthropic's compliance review notices, one value covers all three examples. The requests for Claude Platform on AWS and for Google Cloud (Anthropic managed) both send the same version header as the request to `api.anthropic.com`:

```bash
-H 'anthropic-version: 2026-10-21'
```

Oskar replaces his three entries with a single constant, `2026-10-21`. The `anthropic-version` header is an optional string on this endpoint, yet all three examples include it. His per-provider settings now hold the URL and the authentication: an API key bearer header for the direct host, SigV4 signing plus `anthropic-workspace-id` for AWS, and a gcloud bearer token for Google Cloud.